**Times and commits reported for a plugin marketplace**

Times in a Claude Enterprise plugin marketplace listing follow RFC 3339, as in `2026-03-14T09:26:53.589793Z`. The creation time uses that format in `created_at`, and the end of the latest finished synchronization attempt uses it in `last_sync_ended_at`. A value like `9fceb02d0ae598e95dc970b74767f19372d61af8` is the commit read by the last attempt that reached the repository, stored in `last_sync_read_sha`. A marketplace with no repository synchronization has null in `last_sync_ended_at` and in `last_sync_read_sha`. All three fields come from List Plugin Marketplaces in the Claude Plugins API.